**Q: I'm a loan officer, and I feel like half my day goes to clicking around my pipeline. A colleague mentioned the nCino Mortgage LO MCP plugin for Claude. What could I actually get done just by chatting with it?**

The Claude marketplace listing for nCino Mortgage LO MCP names five kinds of work that loan officers can do through conversation with Claude:

- search and triage loans
- check loan status and detail
- reassign loans
- update borrowers
- check verification status

These conversational requests take the place of clicking through the nCino Mortgage pipeline. Some of them only look information up, while reassigning a loan or updating a borrower changes it. According to the listing, every action runs against your existing permissions and is written to the audit trail.